**Q: We keep our invitees in a spreadsheet. My understanding is that I can attach it as a CSV, and Claude can load it into RSVPify and handle tags and seating too. Have I got that right?**

You have. Managing the guest list is a listed use of the RSVPify connector for Claude, and the example prompt on RSVPify's Claude marketplace listing combines those steps:

"Import the attached CSV of 972 guests into the Leadership Summit event. Tag anyone from Acme's exec team as VIP and seat them at the head table."

That one request asks Claude for three things: bring the guests from the attached CSV into a named event, apply a VIP tag to one company's executive team, and place those people at the head table.